Noah, a school administrator, has just started using Claude and cannot think of what to hand over. His plan is to read through next week's appointments with a notepad and guess which ones an assistant might help him prepare for.

Looking through a calendar is a sound way to find such tasks, and Claude can do that review for him. The condition is that his calendar must first be connected to Claude through a connector, the link that is set up between Claude and a tool such as a calendar. Once the calendar is connected, Noah can ask something like "Look at my calendar and identify a few tasks you could support me with." Claude then picks out tasks from his schedule where it could help as a thinking partner. Until that connection exists, the notepad review remains his to do.